A platform engineer at a weather-data service is writing a Java tool that lets an agent upgrade a dependency across two related GitHub projects. He wants to assemble the set of projects as one collection, and he needs to know what type its elements should have.

For Claude Managed Agents, available under `client.beta()` in the Java SDK, the element type is `SessionCreateParams.Resource`. A session resource is something mounted into a session, here a repository. Each repository is first described with `BetaManagedAgentsGitHubRepositoryResourceParams`, then wrapped in `SessionCreateParams.Resource.ofGitHubRepository(...)`, and the wrapped values are collected with `List.of(...)`:

```java
import java.util.List;

var frontend = BetaManagedAgentsGitHubRepositoryResourceParams.builder()
    .url("https://github.com/org/frontend")
    .mountPath("/workspace/frontend")
    .authorizationToken("ghp_your_github_token")
    .build();
var backend = BetaManagedAgentsGitHubRepositoryResourceParams.builder()
    .url("https://github.com/org/backend")
    .mountPath("/workspace/backend")
    .authorizationToken("ghp_your_github_token")
    .build();

var resources = List.of(
    SessionCreateParams.Resource.ofGitHubRepository(frontend),
    SessionCreateParams.Resource.ofGitHubRepository(backend));
```

The result describes both repositories for a single session, each with its own URL, path and token.